Phase 6 (Validation & Quality Check) of `/plugin-dev:create-plugin`, from the plugin-dev plugin for Claude Code, closes with a report and a question. Claude presents a summary of validation results, any remaining issues, and an overall quality assessment. It then asks the user: "Validation complete. Issues found: [count critical], [count warnings]. Would you like me to fix them now, or proceed to testing?" The bracketed placeholders stand for the number of critical issues and the number of warnings.